# Troubleshooting: `organization_media_urls_disabled` on the Claude API

**Symptom.** A Messages API request carrying an image or PDF by URL fails with the error code `organization_media_urls_disabled`, while base64 requests succeed.

**Background.** Claude can read JPEG, PNG, GIF and WebP images from the web when the `image` content block uses the `url` source type in place of `base64`. An organization-level setting, **Allow images and PDFs by URL**, governs this. It starts out on.

**Cause.** An organization admin has switched the setting off on the **Capabilities** page of the Claude Console. The switch exists only on the Claude API, Claude Platform on AWS, and Claude Models on Google Cloud (Anthropic managed).

**How the change appears on each surface**

| Surface | Effect on a `url` image or PDF |
| --- | --- |
| Messages API | The request fails with `organization_media_urls_disabled` |
| Message batch | Each affected request gets an `errored` result |
| Claude Managed Agents session | The agent carries on without the file, even one sent before the switch was turned off |

**Fixes**

1. Send the file as base64, or upload it with the Files API and reference the returned `file_id`. Both source types work while the setting is off.
2. Ask an admin to turn the setting on again, and allow up to an hour for the change to apply.
3. In Managed Agents sessions, resend each dropped file in a new message. Re-enabling the setting does not give the agent the file back.

**Wrong place to look.** The **Capabilities** page also has settings for web search, web fetch and the MCP connector. Those are separate from the one that controls URL image and PDF sources.